When a federation rule spans several workspaces, a workload federating with the Claude API has to add a workspace ID to what it sends. That value joins three others needed regardless of how many workspaces the rule covers: the organization ID, the ID starting with `svac_` that names the service account, and the ID starting with `fdrl_` that names the rule. All of them travel in each Workload Identity Federation token-exchange request.